A marketing analyst uses one language model to score product descriptions written by another. She rescored yesterday's outputs without changing a word, and several verdicts flipped.

The eval-audit-and-sweep skill, in Anthropic's cwc-workshops repository, includes a check for this in its audit checklist. The procedure is to run the grader two or three times on the same prediction/expected pair. A changing result means the eval carries grader variance on top of model variance, and the checklist says this is especially common with LLM judges, graders that are themselves language models. A grader should be deterministic or have its variance measured. Where the nondeterminism is intentional, the checklist says to measure that variance and report it separately.